A tester files a bug against a fantasy-campaign builder: "Stream freezes for a few seconds, then a status line about the monster lookup appears." The app streams from Claude Fable 5.2 on the Messages API.

That status line is a progress update, one of the short notes that Claude writes between tool calls. The app receives its text because it sets `thinking.display` to `"updates"` and sends the beta `thinking-display-updates-2026-08-18`. In a stream, a pause of several seconds just before a progress update arrives is normal timing, so the report describes expected behavior.

The developer can close the bug and adjust the interface instead. Keeping the previous note or a spinner visible during the gap tells the game master that work continues, and any stall warning should allow for a wait of several seconds at that point.